**My Python handler for Claude's bash tool launches a new shell per command, and `cd` never sticks. What should I do differently?**

Start a single long-lived bash process and feed every command into it. The Claude API's bash tool, where your application executes the commands Claude requests, is built around a persistent session. In Python, open the shell once with `subprocess.Popen`, using pipes and text mode:

```python
import subprocess

process = subprocess.Popen(
    ["/bin/bash"],
    stdin=subprocess.PIPE,
    stdout=subprocess.PIPE,
    text=True,
)
```

Write each command to `process.stdin` and read its output from `process.stdout`. Since the same process handles everything, state such as the working directory carries over. To check, run `cd /tmp && pwd`, then run `pwd` as a separate command: it still prints `/tmp`. This snippet is minimal and omits timeouts, credential removal and stderr handling.